Claude's Home Screen widgets, the personal widgets that a user asks Claude to make in a chat, are in beta in the Claude app. On iPhone and iPad they need iOS 26.4 or later, and on Android they need version 12 or later. The plans covered are Pro, Max, and Ultra, and the Claude changelog entry of December 14, 2026, lists the account type as Individual.